**Questions and answers on the cost and practicality of always-on agents**

These answers draw on "Building always-on agents," a Claude Platform guide by William Hu that Anthropic published on November 13, 2026.

*Does an always-on agent spend tokens around the clock?*

It does not. The phrase "always on" only describes the user experience. In operation, the agent does brief runs of work separated by long stretches asleep, and no tokens are spent during the sleep.

*Does that cycle have an end?*

No. After each run the agent goes back to sleep, and the pattern repeats indefinitely.

*Why did these agents see a resurgence?*

The guide attributed it largely to recent model advancements, which made always-on agents more practical to run. It named two: better judgment and cheaper intelligence.

*What did better judgment refer to?*

The guide said that the latest models, as of its publication, were more reliable in two respects: understanding user intent and knowing when to check in.

*Which tasks gained most from falling costs?*

Long-horizon tasks benefited the most, according to the guide.

*What evidence was given for that?*

The guide compared Opus 5.5 with Opus 5. Measured per solved task on one long-horizon coding benchmark, Opus 5.5 cost 78% less than Opus 5, compared with 40% less on typical workloads. The larger figure applies to that one benchmark.